Claude Opus 4.5 is deprecated on the Claude API and on the other Anthropic-operated platforms. Claude Opus 4.1 is retired on that same set of platforms. Those statuses do not fix the timing everywhere: Claude Models on Google Cloud (Google managed) and Amazon Bedrock each set their own retirement schedules for models.